A Claude API response can begin so fast that it is serialized while cache diagnostics is still comparing the request against the one named in `previous_message_id`. Such a turn shows neither a match nor a divergence, so the application should draw no conclusion and look at the following turn's result. This pending state is recognizable because `diagnostics` is an object, not `null`, and it reads `{"cache_miss_reason": null}`.